**Developer tier of Website SEO Audit**

Website SEO Audit, the plugin made by Pagespool, carries the developer tier "Verified" on its Claude marketplace listing. The marketplace explains the tier this way: "Verified plugins come from developers whose identity Anthropic has verified." The label is therefore a statement about the identity of the developer behind the plugin, which in this case is Pagespool.